API-side parsing is the reason the Claude API's citations feature can guarantee valid references. Citations connect a claim in Claude's response to a location in a document you provided. The API itself parses each citation into a defined response format and extracts `cited_text`, the supporting passage, directly. As a result, every citation is guaranteed to contain a valid pointer into the supplied documents. This reliability is one of the feature's advantages over prompting Claude to cite sources.